Adaptive thinking, supported by Claude 4.6 and later models and by Claude Mythos Preview, hands Claude the decision about whether a request needs reasoning and how much. Harder queries and higher effort levels lead to more reasoning. Anthropic recommends it for agentic work on the Claude API, which includes multistep tool use, complex coding, and long-horizon agent loops. It is enabled with this `thinking` value:

```text
thinking: {type: "adaptive"}
```